Before approving access for a newly added service in Claude, a user should read what the service is asking permission to do and hold back from casually handing over sensitive data or systems. The moment for that review is the sign-in flow, which may redirect to a third-party authentication provider or appear as a form inside Claude. That flow is the authentication step for a remote MCP server, meaning a Model Context Protocol server hosted on the internet and added to Claude as a Custom Connector.